**Q: I'm new here. My app calls the Claude Messages API with web search turned on, and I'd like it to stick to a few sites I trust. Where does that setting go?**

It goes on the tool itself, inside your request. In the Messages API, you apply web domain restrictions by setting `allowed_domains` or `blocked_domains` on the `web_search` tool or the `web_fetch` tool in the request you send.

Since you want only a few trusted sites, `allowed_domains` is the field that fits: it names the domains the tool is permitted to use. The opposite approach is `blocked_domains`, which names the domains to exclude. The same two field names work on `web_fetch`, the tool that retrieves web content, if you use it as well. Web domain restrictions have the status Available in the Messages API for all models.